A release engineer has a shell script that sets up the worktree whenever Claude Code creates one. She would like the script to also pop up a desktop notice saying the new working copy is ready.

Her script is a command hook on the `WorktreeCreate` event. Claude Code hooks normally send such notices through `terminalSequence`, a JSON output field holding an escape sequence that Claude Code emits. That route is closed here: a `WorktreeCreate` command hook can't return JSON, because Claude Code reads its stdout as the worktree path.

An HTTP hook avoids the conflict. It is an endpoint that receives the event as a POST request body and answers with a response body. An HTTP `WorktreeCreate` hook returns JSON and can include `terminalSequence`. As on other events, Claude Code writes the sequence only in an interactive session while its interface is open, not with `-p` or in the Agent SDK.